**"At least 2,000 words" is the wrong instruction**

Agronomists use a literature-survey tool to digest field-trial papers they will never open themselves. To stop Claude Opus 5.6 from dropping findings, the developer wrote "produce at least 2,000 words" in the system prompt of the Claude API request.

Anthropic's wording for fuller written work goes the other way: it removes length targets and explains why omissions hurt. The developer replaces the word count with this system prompt text:

```text
Do not set yourself a word, page or item target. Keep each point tight, but never shorten the work by leaving points out: the reader uses it as the full record and will not re-read the sources, so anything omitted is lost to them. Keep any summary short and let the body run as long as the material needs.
```

Individual points stay tight and the summary stays short, while the body takes whatever room the papers need. The text suits cases where more detail is needed; it lengthens responses and raises their cost, so it is not meant to be added by default.